Beatriz joined a project where previous developers had set up a number of specialised agents for Claude Code, and nobody had kept a list. She started opening folders one by one to work out what existed before she wrote a new agent that might duplicate an old one.

A single CLI command gives that inventory. Claude Code 2.1.50, released February 20, 2026, added `claude agents`, which lists all configured agents. It is a subcommand of `claude`, run from the terminal:

```bash
claude agents
```

Beatriz checked with `claude --version` that her install was 2.1.50 or newer, since the command was introduced in that release. She then ran it and compared the listed agents against the one she had planned to write.